Each new client of a bookkeeping-for-freelancers startup gets its own agent, created by a signup script on the company's self-hosted Claude Managed Agents server. The developer wants every one of those agents watched for misbehavior, including the ones that don't exist yet.

Risk detection is the feature in which Claude reviews agent sessions daily and reports risky behavior. Getting started takes two steps: choose which agents it covers, then run a first check.

At the first step, the recommended choice is all agents. With that setting, an agent created later is reviewed automatically, so next week's signups are covered without anyone going back to add them. One precondition applies: some servers can't run risk detection, so the developer should check availability first.